### Our fleet is all Opus and Sonnet. Which versions can have refusals retried by the API?

*We've got services pinned to several Opus and Sonnet releases, and I'd like to know which ones qualify before rolling anything out.*

Five Opus and Sonnet versions are listed for server-side fallback, the beta Messages API feature that reruns a declined request on a fallback model. On the Opus side they are Claude Opus 5.6, Claude Opus 5.5 and Claude Opus 5. On the Sonnet side they are Claude Sonnet 5.6 and Claude Sonnet 5.5. Their IDs are `claude-opus-5-6`, `claude-opus-5-5`, `claude-opus-5`, `claude-sonnet-5-6` and `claude-sonnet-5-5`.

Services on those versions can add `fallbacks` and the `server-side-fallback-2026-07-01` beta, on the Claude API or Claude Models on Google Cloud (Anthropic managed). A service pinned to a model outside the supported list should use client-side fallback instead.